An app that already keeps sessions somewhere can connect that storage to a commerce-agents service by implementing six methods: `read_state`, `write_state`, `read_messages`, `write_messages`, `delete` and `session_ids_for_user`. State writes must compare and set on the record's version, while expiring sessions remains the store's job. The surrounding code is copied from the `anthropics/commerce-agents` examples, namely `examples/demo_common/sessions.py` along with `build_app`, `append_user_turn` and `stream_turn` from `host.py`. According to `/scaffold-commerce-agent` in the commerce-builder plugin, the six overrides go in a subclass of `SessionStore`.